**I was browsing Anthropic's oncall-kit repo on GitHub and found INC-2003.md, a thread about a flaky CI test. Is that a real Anthropic incident?**

No, it is made up. The anthropics/oncall-kit repository keeps fictional incident threads as test fixtures under `test-fixtures/corpus/threads/`, and INC-2003.md carries the label "FICTIONAL — test fixture" in its heading.

The thread, dated 2026-05-12, depicts an on-call responder named Dan Kovac working a `ci-flaky-test` alert. He scopes the failure rate by pipeline with `sum(ci.test.failures) by (pipeline)`, checks recent releases and merges, and reads one full failure log. He traces the root cause to a single test flaking on spot runners because of resource contention. His fix is a temporary skip with an expiry, routed to the owner, and he resolves the incident at the +25m mark once metrics return to baseline.